**The telemetry batch buffer in Agent SDK runs**

The batch buffer is where the Claude Code CLI, launched as a child process by the Claude Agent SDK, holds OpenTelemetry data between exports. Its contents do not survive a kill: if your process is killed before the CLI shuts down, everything still in the buffer is lost. A second loss window exists at clean exit, where the final flush has a short timeout and can drop spans when the collector is slow. Lowering the export intervals shrinks both windows.